**Three mistaken beliefs about Claude Mythos 5.1, corrected**

Claude Mythos 5.1 is the same model as Claude Fable 5.1, offered only to organizations verified through Anthropic's verification programs. Each belief below sends a developer to the wrong place or the wrong number.

**"Claude Mythos 5.2 is out, so 5.1 must already be retired."** Claude Mythos 5.2 is the current Mythos model, yet Claude Mythos 5.1 has the status Active (verification required), and its retirement will come no sooner than September 1, 2027. A newer version does not tell you where an older one stands. The page that does is "Model deprecations", at https://platform.claude.com/docs/en/about-claude/model-deprecations, where each Claude model appears with its lifecycle status and retirement commitment.

**"One prompt caching percentage works for all Claude models."** Reads from the prompt cache are priced relative to the base input price, and the ratio depends on the model. Claude Mythos 5.1 charges $0.25 per million tokens (MTok) for a cache read, 2.5% of its $10 input price, while Claude Opus 5.6 charges 5% of its own. Writing to the cache on Claude Mythos 5.1 costs $12.50 / MTok for the 5m cache and $20 / MTok for the 1h cache. To look up caching rates for a model, open https://platform.claude.com/docs/en/about-claude/pricing, the Pricing page of Claude Platform.

**"The system card is where I look up specifications."** Specifications are figures such as the 1M-token context window and the 128K-token maximum output of Claude Mythos 5.1. The system card for Claude Fable 5.1 and Claude Mythos 5.1 serves another purpose: it reports how the models were evaluated for safety and what was decided about their deployment.